nvm, when installed in both WSL and Windows, can break Node version switching for a Claude Code installed in WSL with `npm install -g`. WSL imports the Windows PATH by default, and the Windows nvm takes priority. Most commonly, nvm simply isn't loaded in the WSL shell. Adding its loader to `~/.bashrc` or `~/.zshrc` fixes that permanently:

```bash
export NVM_DIR="$HOME/.nvm"
[ -s "$NVM_DIR/nvm.sh" ] && \. "$NVM_DIR/nvm.sh"
[ -s "$NVM_DIR/bash_completion" ] && \. "$NVM_DIR/bash_completion"
```

To load it for the current session only, run `source ~/.nvm/nvm.sh`. Native-installer users can ignore this issue.